**Identity provider redirects in Claude for Government**

The identity provider redirect is what Claude for Government does with sign-ins once single sign-on is connected: it sends them to the agency's provider. There is an exception for repeated sign-ins. A second sign-in from the same browser within a few minutes may not be redirected again. Connecting Claude Desktop right after signing in on the web is one example of this case.